**Q: We push helper settings from our bootstrap server, and I expected them to apply right away. Why does Claude Desktop on 3P need the user's approval?**

The credential helper keys are marked consent required in Claude Desktop on 3P (third-party mode): `inferenceCredentialHelper`, `inferenceCredentialHelperWindows`, `inferenceCredentialHelperArgs`, `inferenceCredentialHelperTtlSec`, `inferenceCredentialHelperTimeoutSec` and `inferenceCredentialHelperSilentRefreshEnabled`. When a bootstrap server, a server that returns configuration to the app, delivers one of these values, it applies only after the user approves it. The exception is when machine-scoped device management set that server's address. The `trustBootstrapDelivery` key ("Trust bootstrap-delivered settings") overrides this default. Values set in an MDM profile, the local configuration file or the Enterprise Admin Console apply without approval.